**Finding out which browser action Claude requested**

Code that looks for an `action` key inside `input` finds nothing when handling the browser use tool on the Claude API, because `input` is limited to the called action's own parameters. The action itself is identified one level up: each action is a member tool, and the block's `name` field holds the member's name. A second field, `toolset_name`, has the value `"browser"` on every such block. In this call, `read_page` is the member and `filter` is its parameter:

```json
{
  "type": "tool_use",
  "id": "toolu_01UvHU5cDyTZ2vXKf5wCkPqR",
  "name": "read_page",
  "toolset_name": "browser",
  "input": { "filter": "interactive" }
}
```